# Planning Dialogue: A Portuguese and Hindi Project on Claude Managed Agents

Two engineers are planning a project on Claude Managed Agents that must work in Brazilian Portuguese and Hindi.

**Ravi:** Do we have to request language support for Managed Agents?

**Inês:** No. Multilingual support, which lets Claude take input and produce output in many languages, is always on in Managed Agents.

**Ravi:** Where can we run it?

**Inês:** Three platforms offer multilingual support through Managed Agents as well as the Messages API, for all models: the Claude API, Claude Platform on AWS, and Claude Models on Google Cloud (Anthropic managed).

**Ravi:** We already use Google Cloud, so that settles it.

**Inês:** Check which offering first, because there are two. The Anthropic managed one lists both APIs for multilingual support. Claude Models on Google Cloud (Google managed) lists just the Messages API. For a Managed Agents design, the Anthropic managed offering is the one that fits.

**Ravi:** And the model?

**Inês:** We compare the tiers and balance multilingual quality against cost and latency. On the zero-shot Global-MMLU benchmark, run with adaptive thinking at `max` effort, Claude Sonnet 5.6 reaches 99.1% of its own English score in Portuguese (Brazil) and 98.8% in Hindi. That gap is under about 1 percentage point, so it is within measurement noise. Those scores compare languages inside one model, and we should not use them to rank models.

**Ravi:** Suppose the Hindi output reads poorly in our tests.

**Inês:** Then we work on the prompt. General prompting techniques for Claude improve multilingual output as well. We should also state the input and output languages explicitly and send Hindi in its native script rather than transliterated.